The page titled "Define success criteria and build evaluations" is where Anthropic's documentation sends developers who are not yet ready to engineer prompts for Claude. It offers tips and guidance for the preparation that comes first. Anthropic's prompt engineering guide assumes three things are in place (clearly defined success criteria, ways to test against them empirically, and a first draft prompt) and points to this page when they are not.